Two colleagues building a board-game rules helper try to connect the same AWS key to the same workspace. It works for the senior engineer and fails for the new hire. Since the key and its policy are identical in both attempts, the difference is who is signed in.

On Claude Platform on AWS, attaching a customer-managed encryption key (CMEK) depends on the permissions of the signed-in principal, the AWS identity performing the action. That principal needs three permissions on the key:

- `kms:DescribeKey`
- `kms:Encrypt`
- `kms:Decrypt`

The new hire's identity can describe the key but lacks the other two. After an administrator grants `kms:Encrypt` and `kms:Decrypt` on that key, he clicks **Save** again. Because Claude Platform on AWS has no **Verify** step, missing permissions only show up during the attach.